**Is there a web page where I can look at the trace for a Claude Managed Agents session? Also, my API key isn't in the Default workspace, if that matters.**

There is, and the workspace does matter. The trace URL is built from the session ID. After creating a session with `client.beta.sessions.create` in the TypeScript SDK, you can print the link like this:

```typescript
console.log(`Trace: https://platform.claude.com/workspaces/default/agents/sessions/${session.id}`);
```

The `default` segment after `/workspaces/` is correct only when the API key belongs to the Default workspace. Since yours lives elsewhere, replace `default` with your workspace ID and leave the rest of the path, `/agents/sessions/` followed by the session ID, as it is.